Finding vulnerabilities that can be exploited in a running application is the aim of one Claude Marketplace listing announced on November 4, 2026. The application is built from its source code in an isolated microVM, a small virtual machine, and the live result is probed. For reproducible vulnerabilities, teams receive custom remediation recommendations that help them fix what Claude finds. Anthropic lists the product as Chainguard Harness, from Chainguard.